**Why a managed sandboxing policy is not fully fixed**

Requiring Bash sandboxing through managed settings does not freeze every Claude Code sandbox option, because only some settings can be locked. Two parties can relax the restrictions on Claude's shell commands. A repository does it with the two settings files it can carry, `.claude/settings.json` and `.claude/settings.local.json`. A developer does it either by passing the `--settings` flag or by editing user settings, which live in `~/.claude/settings.json`.